# How to draft a delegation plan with Claude

A delegation plan sets out which parts of a task you keep and which parts you hand to AI. Claude Academy's AI Fluency Framework Foundations course has you practice making one in its Delegation exercise. The steps are as follows.

1. **Choose a simple task.** Take something fairly small from your work or personal life. Drafting an email, outlining a presentation, and planning a meeting or event are all suitable.

2. **Start a conversation with Claude and share the task.** The course offers this example opening, with your task filled in at the brackets:

```
Hi Claude, I'm preparing how to [insert task] and want to discuss with you what a delegation plan may look like for figuring out which parts I should delegate to an AI like you vs. not. Can you help me with this?
```

3. **Explore three questions together.**
   - What is the overall vision for the task, and what would a good result look like?
   - What separate pieces of work are needed to get there?
   - Which of those pieces call for human expertise, creativity or judgment?

4. **Keep it a conversation.** Avoid simply making statements or listing answers to the three questions. Chat back and forth, because you may see something that Claude doesn't, and Claude may see something that you don't.

5. **Create the plan jointly.** The result should be simple, and it should draw on both your strengths and the AI's strengths.